Before building a support inbox assistant for a bicycle shop, Diego wants the smallest possible test: send Claude one greeting through AWS Bedrock from JavaScript and print whatever comes back. His AWS credentials are already in `~/.aws/credentials`, where the AWS Node SDK recognises them.

The Anthropic SDK for AWS Bedrock (`@anthropic-ai/bedrock-sdk`) does this with `client.messages.create` on an `AnthropicBedrock` client:

```js
import { AnthropicBedrock } from '@anthropic-ai/bedrock-sdk';

const client = new AnthropicBedrock();

async function main() {
  const message = await client.messages.create({
    model: 'global.anthropic.claude-sonnet-5-6',
    messages: [{ role: 'user', content: 'Hello!' }],
    max_tokens: 1024,
  });
  console.log(message);
}

main();
```

The request carries three fields. The `model` field holds the identifier `global.anthropic.claude-sonnet-5-6`, `messages` is an array with one entry whose `role` is `'user'` and whose `content` is the greeting, and `max_tokens` is set to 1024. Diego awaits the call inside an async function and logs the resulting `message`.